**Who can see how an organization uses Claude**

Monitoring what a team does with Claude, which features it adopts and what it spends depends on plan and role. An Enterprise plan Admin can see every view apart from Spend, while Enterprise Owners and Primary Owners can see Spend too. For Team plans, the eligible roles are Owner and Primary Owner. The feature behind these views is usage analytics, found in the admin dashboard, and it also supports exporting detailed reports.